A bridal-wear retailer with two brands builds a search form with three boxes: brand, project and employee. Filling in a project plus an employee fails, and so does choosing a project with "both brands" selected.

The form calls Claude's Compliance API at `GET /v1/compliance/apps/sessions/remote`, which lists remote sessions, those that run in the cloud. Each failure is a 400 `invalid_request_error`:

```text
project_ids[] cannot be combined with user_ids[].
project_ids[] requires exactly one organization_ids[] value.
```

Whenever `project_ids[]` is present, the request must name a single organization and leave `user_ids[]` out:

```text
GET /v1/compliance/apps/sessions/remote?organization_ids[]={organization_id}&project_ids[]={project_id}
```

Omitting `organization_ids[]` breaks the rule just as sending two values does. The form can disable the employee box and insist on one organization as soon as a project is picked.